Mei runs a small tutoring business and has written some code before. She wants to add an assistant to her booking site that calls Claude directly from her own application. She already uses Claude Code in the terminal, and until now she has explained from scratch, every time, that the project builds on Anthropic's API.

The feature that fits is the `/claude-api` skill, which Claude Code 2.1.69 (March 5, 2026) added for building applications with the Claude API and the Anthropic SDK. Her task is that case exactly: Claude Code is the tool she codes with, and the Claude API is what her finished application calls. In a Claude Code session she types:

```
/claude-api
```

If she is unsure whether her installation is recent enough, `claude --version` prints the installed version, which should be 2.1.69 or later.